Claude Managed Agents (beta) is not eligible for zero data retention (ZDR). One exception exists: self-hosted Managed Agents under Legacy ZDR. The status applies to the endpoints `/v1/agents`, `/v1/sessions` and `/v1/environments`. Sessions in Managed Agents are stateful resources, and a session's transcript persists until the developer deletes it.